# Worked example: tracing Claude Tag actions back to their origin

An Owner of a Claude organization notices three things that seem to come from Claude Tag: a pull request, a Slack message, and a changed record in a connected ticketing service. She wants to know where each came from.

Her first stop is the **Scheduled work** tab of the Claude Tag Activity page, which lists routines set up in channels. The **View details** dialog of each routine shows **Created by**, the member who set it up. That identifies who created a routine, but Claude Tag has no per-action log of every task and who asked for it. She has to follow each action through its attribution.

**The pull request.** Its author is the Claude GitHub App, the identity shown on commits and pull requests when Claude acts as itself. Each of them links back to the Slack thread it came from, so she follows the link.

**The Slack message.** It was posted by the Claude app. Claude's work happens in threads that anyone in the channel can read, so she reads the thread.

**The ticket change.** Outside Slack and code, actions that Claude takes as itself appear under the service account that the admin created for the connector. She searches the ticketing service's own audit log for that account, which her security team already monitors.

Had the ticket change been absent under the service account, one exception would be worth checking. In channels, Claude acts as itself unless a task uses a member's personal connectors. Those run with that member's permissions and are recorded under the member's name.